A developer building a usage report may look for a count of tool catalog searches in a Claude API response and find none. That absence is expected. What does get counted is the definitions brought into context by a search, and they are ordinary input tokens, no different from definitions loaded up front. Because the tool search tool is not metered on its own, `usage.server_tool_use` carries no entry for it.